`/product-tracking-generate-implementation-guide` is the skill in the Product Tracking Skills plugin that supplies patterns specific to an analytics SDK. It is followed by `/product-tracking-implement-tracking`, the final step of the plugin's initial lifecycle. That last skill generates typed wrapper functions, identity management and integration code ready for the codebase.